**Q: I've built small Zoom bots already and would like to see how a whole application fits together. What should I study next?**

Try task-manager-sample (github.com/zoom/task-manager-sample). The Zoom plugin's Team Chat samples reference, found in Anthropic's knowledge-work-plugins repository, recommends it for learning full application architecture. It describes the sample as a full-featured task management application with CRUD operations, meaning that tasks can be created, read, updated and deleted. Beyond those four operations, the listed features are task assignment, due date tracking, status management and persistent storage. The reference's overview table lists it as an advanced Node.js sample, best for a "Full CRUD application."